Running Bash commands, manipulating files directly, and writing code in non-Python languages go beyond the original code execution tool on the Claude API, which was Python-only. Those abilities came with v2 of the code execution tool. Anthropic released that second version as a beta on September 2, 2025, as a replacement for the Python-only one.